# Troubleshooting: the JSON parser rejects Claude Sonnet 5.5 replies

**Symptom.** An application on the Claude API tells Claude Sonnet 5.5 in the prompt to answer in JSON. The task needs a little working out, for example ranking items. Parsing the whole response text fails, although a correct-looking object sits at the bottom of the reply.

**Cause.** When the format is requested only in the prompt, Claude Sonnet 5.5 often reasons in the visible text first and puts the JSON last. The answer inside that JSON is usually right. The failure lies in a parser that assumes the reply contains JSON and nothing more.

**Fix A: switch to structured outputs.** If this feature is available to you, it returns text that already matches your schema, and the extraction problem disappears.

**Fix B: extract the last JSON value.** Look only at `text` blocks, and count a `stop_reason` of `"max_tokens"` as a failure. Attempt a parse at every `{` or `[`; after a success, resume where that value ended so that inner values are not picked up separately. Keep the final value, verify its fields and retry once if they are wrong.

**A tempting fix that fails.** Slicing from the first `{` to the last `}` is unreliable. Now and then the model writes a draft ahead of its final JSON, and the slice would span both. For answers made of consecutive values, like one record on each line, keep the last run of values that have only spaces, commas or line breaks between them.

**Fix C: use `xhigh` effort with adaptive thinking.** The working then moves into the model's thinking, and the reply is nearly always bare JSON, at roughly the same total output tokens as `high`.